An office manager at a dental practice keeps a spreadsheet of the software the front desk uses. A receptionist wants to add an email plugin to Claude, and the manager needs two entries for the sheet: what comes in the package and which address it talks to.

The plugin is Mailopoly, and its page in the Claude marketplace on claude.com answers both under "What's included". There are two components. The first is a connection that is itself named Mailopoly, and it connects to `fastapi.prod.aws.mailopoly.com`. The second is named `connect-mailopoly`, and its description begins "Sign in to Mailopoly so its email tools work." The manager can record the host name against the first component and note that the second handles signing in.